`client_asserted` is a `provenance` type on messages from the Compliance API endpoint GET `/v1/compliance/apps/sessions/local/{local_session_id}/messages`. It marks assistant content that the client supplied as conversation history, as opposed to content Claude produced during the session. The `content` field shows what the model received, but its authorship is not verified. User-role messages never carry this type. It can result from normal request or client processing, not only from client modification.